**Getting an answer after a harmless request is declined**

Suppose an application sends a harmless prompt to `claude-fable-5-1` through the Claude API, and the response comes back with `stop_reason` equal to `refusal`. The way to get an answer is to try the request again on a different model. A developer can write that step by hand, detecting the refusal and sending the request to a second model. The two other options for the same job are named server-side fallback and client-side fallback.